**Academic standards in all 50 states, plus rollout controls**

A connection to academic standards in all 50 states, along with the same teaching skills, is what teachers receive when their US K-12 school or district adopts Anthropic's Enterprise offering for educators. The administrators who handle deployment are covered as well: Anthropic says they are given the controls needed for rolling the product out. Both the teacher side and the administrator side belong to the school and district offering of Claude for Teachers, which is free for qualifying organizations.